# Environment Variables in the Zoom Plugin's Virtual-Agent Skill

The Zoom plugin is a partner-built Claude plugin for planning, building and debugging Zoom integrations, kept in Anthropic's knowledge-work-plugins repository on GitHub. Its virtual-agent skill carries a reference file, `references/environment-variables.md`, which sorts the configuration for Zoom Virtual Agent work into two groups. One is headed Web Embed Runtime and the other Knowledge Base API Automation.

## The Web Embed Runtime group

Four variables make up the first group: `ZVA_API_KEY`, `ZVA_ENV`, `ZVA_CAMPAIGN_ID` and `ZVA_ENTRY_ID`. All four begin with the prefix `ZVA_`. The first of them, `ZVA_API_KEY`, stores the Virtual Agent API key that goes with the campaign SDK script. The second, `ZVA_ENV`, names the deployment region, and the reference gives it two possible values, `us01` and `eu01`.

## The Knowledge Base API Automation group

Most of the second group concerns Server-to-Server OAuth, which the reference abbreviates as S2S. `ZOOM_ACCOUNT_ID` is the account ID for the Server-to-Server OAuth app. `ZOOM_CLIENT_ID` and `ZOOM_CLIENT_SECRET` are that app type's client ID and client secret. `ZOOM_ACCESS_TOKEN` is described as a runtime bearer token and is marked as short-lived, a note that none of the other three carries.

## Two kinds of credential

The groups therefore rely on different credentials. A web embed is configured with an API key for the campaign SDK script, held in `ZVA_API_KEY`. Knowledge base automation is configured with S2S OAuth values, whose names start with `ZOOM_`, and a bearer token with a short life.